Content made with Claude Docs or Claude Sheets, like any other artifact from a chat conversation or Cowork session, stays stored until it is deleted. An organization can change that by setting a retention period for artifacts. Enabling Zero Data Retention (ZDR) on Claude for Enterprise does not alter this, since ZDR excludes those artifacts. Its effect on Claude Code is different: there, members of a ZDR organization cannot use artifacts.